A backend developer reviewing an agent's server code wants to know how requests should be routed and where incoming data gets checked. Phase 2b of the Canopy build plan, in Anthropic's archived riv2025-long-horizon-coding-agent-demo repository, lays it out. A Lambda handler router in `index.ts` dispatches to handler modules, and `db.ts` holds the DynamoDB client helpers. Validation uses the shared Zod schemas rather than local copies: project handlers import `CreateProjectSchema` from `@canopy/shared` and validate with `.parse()`. Issue handlers provide create, read, update and delete plus bulk update, all validated via shared schemas. Sprint handlers create, start and complete sprints with a state machine. Board, comment and search handlers complete the set. All handlers must compile and unit tests must pass before the commit "feat: add Lambda handlers with shared schema validation".